Annotated, reproducible reports on genomic data, shareable with cross-functional teams and needing no complex code, are what Anthropic describes as the result of its bioinformatics workflow. In that workflow, Claude connects to 10x Genomics and Benchling, and the data runs through validated bioinformatics pipelines. The product involved is Claude Science, which Anthropic designed for discovery spanning research, publication and analysis. Anthropic compares its way of working to that of a skilled biologist who runs the analysis and traces each step.